Proof that the server stopped a tool call for being high-risk is found on the call's own event in Claude Managed Agents. Take an `agent.tool_use` event with the name `bash` and the input `{"command": "rm -rf /workspace/reports"}`, evaluated by the server under the `auto` permission policy and refused. The tool did not run, the top-level `evaluated_permission` reads `"deny"`, and the server's assessment is written as:

```json
"evaluation": {"type": "auto", "evaluated_permission": {"type": "deny", "reason_code": "high_risk"}}
```